**Q: Our approved policies live as Markdown files, and I'm a bit nervous about letting a tool near them. If I run the regulatory-legal redraft skill, where does its output end up?**

In a new file, not in your approved document. The policy-redraft skill in Anthropic's anthropics/claude-for-legal repository outputs a Policy Redraft Memo and tells Claude to write it to a file named like this, or into the matter workspace:

```
[policy-name]-proposed-redraft-[YYYY-MM-DD].md
```

Its first hard guardrail reads "This is a PROPOSAL, not an edit." For that reason the skill forbids writing directly to the original policy document, such as `[policy-name].md`. The draft filename marks the output clearly as a proposed change.